**Checking a generated host list before sending it**

Code that assembles a host list for an agent's web tool should remove repeats and count the result. Claude Managed Agents (beta header `managed-agents-2026-04-01`) permits each domain once per list, and it treats `example.com` and `www.example.com` as two separate domains. A list with a 65th domain is too long, because the range is 1 to 64, and a domain longer than 255 characters is too long as well. These bounds govern both `allowed_domains` and `blocked_domains` on the `web_search` and `web_fetch` entries.